**Effort and the before-and-after comparison**

Effort is the Claude Platform setting that raises or lowers how much Claude thinks. Its effect on an agent is checked with usage numbers. Record the turn's totals for `output_tokens` and `thinking_tokens`, summed over all requests that answer one question, then adjust effort, ask again, and set the new totals beside the old ones. Summarized thinking text is no substitute for this check, since summaries don't show what the thinking cost.